**`BetaBrowserToolsetConfigs`**

`BetaBrowserToolsetConfigs` is an object in the Claude beta Messages API that provides per-member configuration for `browser_toolset_20260801`. A member is one of the individual tools in the toolset, such as `triple_click` or `wait`. The object has one optional field per member tool. Each field is keyed by the member name, which is the same name that appears on the member's `tool_use` blocks.